**Q: We already know about compaction, tool-result clearing and memory for our Claude agent. Are those the only options for keeping context under control?**

They aren't. Two other levers for managing an agent's context are subagents and programmatic tool calling. Subagents isolate work in their own context, so a piece of the job is carried out in a separate window. Programmatic tool calling keeps large results out of the context window entirely. That differs from tool-result clearing, which drops old, re-fetchable results after they have already landed in the window.

The three you named work differently: compaction summarizes a long conversation, clearing removes old tool output while keeping the record of the call, and memory saves notes to persistent external storage. Subagents sit alongside them as a core context management strategy for long-running agents.